Someone without admin rights on an Azure subscription, AWS account, or Google Cloud project can't run the setup that connects it to an Anthropic organization. That restriction is why a completed link shows Anthropic whose account is calling Claude. Along the way, the organization gives Anthropic read access, which differs by cloud and which the organization can remove afterward. Giving that access is called granting verification access, and the verified account is called a linked cloud account.